**Origin and development of Agent Skills**

The Agent Skills format was originally developed by Anthropic and released as an open standard. It extends AI agents with specialized knowledge and workflows, and a growing number of agent products have adopted it. The standard is open to contributions from the broader ecosystem, and discussion takes place on GitHub at github.com/agentskills/agentskills and on Discord.